An executive assistant at a U.S. transit authority sorts learning resources for several managers. One item concerns using AI to update old government software, and he has to decide whose inbox it belongs in and how to summarize it in a line or two.

The item is Anthropic's webinar "Best Practices for Government: IT Modernization with Claude," available on demand. Its stated audience is CIOs (chief information officers) and IT modernization leaders at U.S. public sector organizations, so it goes to the authority's CIO and to the manager leading system upgrades. For the summary, he can use the four topics the webinar lists under "What you'll learn": "Where to start," "How to keep your team in control," "How to modernize securely," and what's new from Claude for the public sector. He also notes that no live date needs scheduling, since the session is on demand.